A stable launch of large-scale LLM (large language model) services at SK Telecom involved serving the company's custom models and scaling resources quickly. Anthropic's case study on SK Telecom's Claude deployment attributes both capabilities to Amazon Bedrock. It also reports that issues were resolved swiftly and deployment ran efficiently, which it ties to AWS and Anthropic working closely together.